Receiving a response and reading its properties are separate moments in the Anthropic Java SDK, and by default a type mismatch surfaces only at the second one. Picture a Claude API response in which one property has an unexpected type and the rest are fine. The SDK stays silent on receipt, and the application can go on reading the well-typed properties. Once a line of Java directly accesses the bad property, the SDK throws `AnthropicInvalidDataException`.